**Q: What does /journal-entry do?**

`/journal-entry` is a skill in the Finance plugin for Claude Cowork. It prepares journal entries for month-end close, with proper debits, credits and supporting documentation. It is one of the plugin's eight close-week skills, which are structured to read source documents and turn them into a structured accounting record. Like other plugin skills, `/journal-entry` is a starting point: you can ask Claude to edit it with your feedback so that it follows your own practices from then on, for example after working through a batch of contracts for revenue recognition.